**Q: Abstract frameworks don't stick for me. Is there a worked example showing the AI fluency competencies in a real creative project?**

Yes. Part I of the exercises in "The 4D Framework" lesson, in Claude Academy's AI Fluency for Creative Work course, is called "The Loops in Motion." You step through six moments with Maya as she develops a mini-comic. For each moment you name the competency it shows: Delegation, Description, Discernment, or Diligence. After that, you see how the two loops nest, with the inner loop (Description and Discernment) running inside the work and the outer loop (Delegation and Diligence) running around it. You finish by finding the same loops in a collaboration of your own.